**Why tool content comes back shortened**

When a tool call's input or a tool's text output exceeds 10000 characters, the Get chat messages endpoint of the Claude Compliance API shortens it by default and sets `truncated` on the block. A client can ask for the full content with the value -1, although a server-side maximum, if the endpoint enforces one, still applies. For the JSON-encoded arguments in each `tool_use` block, the controlling query parameter is `tool_use_input_max_chars`. For each text item in a tool result, it is `tool_result_max_chars`.